**I keep a few key-value tags on my Managed Agents agent in Bedrock. If I send one new tag in an update, do I lose the rest? And how many can I store?**

You keep the rest. In the Claude Managed Agents Update Agent endpoint on Amazon Bedrock (beta), the `metadata` parameter describes changes to the metadata, key by key. Give a key a string value to add it or replace it, and give it null to delete it. Leaving the field out keeps the metadata as it is.

This body sets `team` and removes `foo`:

```json
{"metadata": {"team": "research", "foo": null}}
```

The stored metadata holds at most 16 keys. Each key can be up to 64 characters long, and each value up to 512 characters. Don't set the whole `metadata` field to null, since that doesn't clear it.